**Q: I'm writing a switch statement on the state of a spend limit increase request from the Claude API. Which cases do I need?**

You need three. The Claude API describes the state with the type `SpendLimitIncreaseRequestStatus`, whose values are the strings `"approved"`, `"denied"` and `"pending"`:

```
SpendLimitIncreaseRequestStatus = "approved" or "denied" or "pending"
```

The type appears as the `status` field of the `IncreaseRequestApproveResponse` object. A `"pending"` request is the kind that the approve and deny endpoints act on, and its `resolution` field is `null` while it stays pending. How a request was resolved is kept apart from the status: the `resolution` field is `auto_approval` for an automatic approval under the organization's auto-approval setting and `decision` for every other resolution.